A path can be refused on a Claude Tag authorization server connection for falling outside every entry in **Allowed API paths**, or for including something that list isn't able to contain. With `/*` as the listed entry, for example, a call to `/graphql` falls outside it. In both situations Claude's request through federated agent access gets HTTP 403, and the reason is "request blocked: this credential lists allowed API paths, and this path is not under one of them or could not be read safely".